An error on a request that combines `claude-opus-4-8` with `speed: "fast"` is expected once the November 30, 2026 removal has taken place. That date ends fast mode for Claude Opus 4.8, about a month after Anthropic deprecated it on October 30, 2026. Claude Opus 5.5 is the migration target for any application that still needs fast mode.